Adaeze builds a status dashboard for a research lab's automated literature summaries. When a scheduled agent is on hold, she wants the dashboard to show whether a run failed or whether the hold has the other recorded cause.

The lab uses the Anthropic Terraform provider, currently in public beta, and its `anthropic_beta_deployment` resource, where a deployment is a configured agent instance set up to run autonomously. The `paused_reason` attribute has two read-only members. One is `paused_reason.error`, which contains the failed run's error. Its alternative is `paused_reason.manual`.

No nested fields for `paused_reason.manual` appear on the provider's reference page, so Adaeze has nothing documented inside it to display. Her dashboard can distinguish the `manual` case from the `error` case, but she cannot write `manual` into the configuration, since it is read-only.